A campaign manager is told her team will start producing content with AI agents. She wants evidence that it works and wonders what happens to the time saved. Cox Communications reported figures on both in Anthropic's June 29, 2026 case study. Its Claude-based marketing suite drove 55% faster speed to market and 40% higher efficiency, and it saw an early indication of a 2-point lift in conversion; that last figure was described only as an early indication. Cox redeployed the freed capacity against new growth rather than cutting. Sellers gained time as well: SAMI, Cox's sales agent, cut the work of preparing for a call from hours to minutes.